Nobody picked an identity when the genealogy site's record-transcription machine was created on Compute Engine, so it runs as the Compute Engine default service account. Its maintainer now wants the machine to reach the Claude API with its Google identity and plans to reuse whatever account is already there.

That account is the wrong one for Workload Identity Federation (WIF), the feature that exchanges a Google-signed identity token for a short-lived Claude API access token. WIF from Google Cloud calls for a user-managed Google service account attached to the workload, not the Compute Engine default service account. The maintainer attaches a dedicated account, such as `inference-worker@my-project.iam.gserviceaccount.com`, to the instance. The metadata server then returns tokens for that account, and the Anthropic federation rule matches on its `sub` and `email` claims. The same prerequisite applies to workloads on Cloud Run, Cloud Functions, App Engine and Google Kubernetes Engine (GKE).